Marcus mentioned his bar date to Claude a few messages ago, and he discussed his classes in a different chat last month. Starting setup for the law-student plugin from Anthropic's claude-for-legal repository, he asks whether he has to say it all again.

According to the plugin's cold-start-interview skill, setup builds a fresh study profile from the student's answers only. It does not read personal Claude history, other conversations, or the CLAUDE.md file in the home directory, so last month's chat is not used and Marcus has to supply his classes here. The bar date is handled differently because it came up earlier in the same conversation. For something relevant like a class or a bar date, the skill tells Claude to ask before folding it in. The general rule is that nothing gets added to the configuration unless the student types it or approves it.